**Clearing out old chats without doing it by hand**

Every Friday, the IT lead at a mid-sized architecture firm reminds staff to delete their stale Claude conversations and abandoned projects. Few people do it, and the clutter keeps growing. The firm is on the Claude Enterprise plan.

Custom data retention controls fit this need. This Enterprise plan feature lets an organization manage how long Claude stores two kinds of data: conversations (chats) and projects. A Primary Owner or Owner logs in, sets a retention period of at least 30 days, and saves. Chats and projects are then deleted once they reach the end of that period, counted from their last activity.

Before saving, the IT lead should know that data already outside the new period is deleted immediately, and deleted data cannot be recovered.